# Preparing an Excel workbook for Claude for M365

Claude for M365 does its work inside the Office app. It sends each step to Office and waits for Office to finish it, so the weight of the file affects how fast Claude gets a response. A smaller used range and lighter formulas shorten the time Office needs for each step. The used range of a sheet runs to its last cell, and formatting on empty cells moves that last cell, so a sheet can count as larger than its data.

Excel has built-in tools that show what makes a workbook heavy. Review, Workbook Statistics gives counts of cells, formulas, and objects. Home, Find & Select, Selection Pane is the place to find hidden shapes and pictures. Both are worth checking before Claude starts work on a large file.

A third tool changes the workbook. Review, Check Performance removes formatting from empty cells. It strips formatting from any cell that looks empty, and that includes cells used for pixel art, so save a copy of the workbook before running it.

Cleanup does not always go far enough. If the workbook is still too large after Excel's own tools have been used, copy the sheets the task needs into a new workbook and give Claude that file. Consider an analyst with twelve monthly sheets who wants a summary of March and April. She checks the counts in Workbook Statistics, saves a copy, and runs Check Performance. The file is still too large, so she copies the March and April sheets into a new workbook and asks Claude for the summary there.